**Commit history: turning the Claude async tool tutorial into an invoicing assistant**

A team started from Anthropic's Python tutorial loop, which calls the Claude Messages API directly and runs slow tools in the background. Their commit messages record why each change was needed.

**1. Replace the stand-in tools.** `run_tests` and `list_packages` are placeholders. They give way to `reconcile_batch` (slow), `pay_invoice` and `list_batches` (quick). The output of `run_tests` started with the package's name, so each new tool repeats its batch or invoice identifier in everything it returns, error text included.

**2. Bound the slow tool.** `reconcile_batch` now has its own time limit, so no call runs forever. It launches a child process, and we verified that the cleanup code, which runs when the loop stops, terminates that child too.

**3. Distrust tool output.** Reconciliation output quotes vendor text that we don't control, just as a test log can carry outside text. It is treated as untrusted. A payment is a risky step, like a deploy, so `pay_invoice` follows the platform's guidance on handling async tool output safely.

**4. Accept more than one user message.** The tutorial's results helper assumes that the last message contains nothing but results, and it rebuilds that message. User text now lives apart from the results. The helper constructs every `user` message, with the results first and the text after them.

**5. Let the user interrupt.** An incoming message ends the waiting in both places: during a hold, when the loop leaves a `wait` call unanswered, and after Claude has ended its turn with a call running.